Unifying Claude Cowork and chat into one Claude preserves what a user already has. Anthropic's changelog lists five things that carry over: chats, Cowork tasks, projects, connectors, and skills. It also says that there is nothing to turn on, so the user has no setting to enable in order to get the unified Claude once the rollout reaches their plan.